**New to the Claude API: do I have to send my prompt to the model and wait for a reply just to see how many tokens it is?**

You don't. The Claude API has `count_tokens`, which returns the token count without running inference, meaning the model doesn't generate a response. Use it to count the tokens in prompts and files. It helps when you are estimating a baseline cost per task from your code: count the tokens, then apply the current per-model rates from Anthropic's Pricing page. A count of one request gives a single-turn estimate, so compare the result with any monthly bill you know. A gap usually means that conversation history grew over multiple turns.